Generating a CA and server certificate yourself with a tool such as `openssl` is a supported way to prepare an MCP tunnel on Claude Platform, a research preview feature. You register that CA in the Claude Console, where you also copy the tunnel token, and you hand the certificate and token to the proxy and cloudflared stack as secrets. The setup component, which would otherwise automate these steps, does not run. This is the manual mode, known in Helm as External mode with `setup.enabled: false`.